A mobile developer's Claude Code mod returns a value from its `settings.read` hook, yet sessions keep behaving as though only his settings files exist. He records a debug log to see why:

```bash
claude --debug-file ./mod-debug.log --plugin-dir ./first-mod
```

Searching it for `settings.read` can turn up two lines with a similar effect but different scope. `settings.read: the merge never settles for <key>` concerns the keys it names: they keep the values from the settings sources, and he should set those keys in a settings file. `settings.read: refused to the engine` means Claude Code's own request for settings was refused, so every hook's value was discarded, his included. For that line he needs to find what refused the request, starting by searching his code for the reason shown in parentheses.